To tell whether a security sign-off is still good, a developer at a garden-center chain adds a guessed validity period to the date it was made. The guess keeps disagreeing with reality.

No arithmetic is needed. In the Compliance API's Security posture results, each shown sign-off is an `attestation` object, and its `state` field decides. Both `in_force` and `null` mean the attestation is in effect; `null` turns up only on manual controls. An attestation stops being in effect at 00:00 UTC on its end date, which the state `review_due` signals.

The response itself carries no end date, and `attested_at` only says when the attestation was made. If the app needs the actual date for a calendar, an end date that was saved is available as the `review_date` of the attestation activity.